A refused push is the moment when an agent first hears from a self-hosted Claude Managed Agents server which branches it may use. Until then, the server doesn't list them. An instruction such as "fix the failing tests and push your work" leaves the destination open, so add the branch name to the prompt, choosing one that your `git.allowed_push_refs` setting covers.